Lucia runs online events for a trade association and has asked her developer for an app that opens Zoom recordings, edits webinars and displays reports. The developer needs the exact permission names, known in Zoom OAuth as scopes.

Five common scopes cover these areas, according to the Zoom plugin's authentication-flows guide in Anthropic's knowledge-work-plugins repository. `recording:read` gives access to recordings and `recording:write` manages them. `webinar:read` reads webinar data, while `webinar:write` manages webinars. `report:read:admin` allows viewing reports.

Lucia's list maps to `recording:read` for opening recordings, `webinar:write` for managing webinars, `webinar:read` for reading their data, and `report:read:admin` for the reports. Her app does not manage recordings, so `recording:write` stays off the request. If a requested scope is not approved for the app, Zoom returns `invalid_scope`, and the developer checks the app's scopes in Marketplace.